**Q: What tabs and columns come in the TRES Finance archived balances export?**

That report is called Asset Balances - Archives. The report catalog in the `tres-report-advisor` skill, part of the TRES Finance plugin for Claude Code, files it under Balance Reports with the API type `ARCHIVED_BALANCES`. The export has four tabs: Fiat Value Summary, Amount Summary By Application, Amount Summary and raw_data, which holds 36 columns. Key columns include Commit Time, Historical Balance and Running Balance (each given in token units, marked T, and in dollars, marked $), Balance State and Unit Price. Asset Name/Symbol, Wallet Name/Address and Platform are listed as key columns too.